The shape of the job points to a first Claude model. A typical agent workload on Claude Platform begins with the newest Claude Opus model, with effort left at the default and performance measured on the workload itself. A job with many requests, tight latency needs and outputs that can be checked points to the low-cost end of the range instead, where the suited model is Claude Haiku 5.5.